**Keys that name the authorization server of a managed MCP server**

`oauth.tenantId`, `oauth.authorizationServer`, `oauth.authorizationUrl` and `oauth.tokenUrl` tell Claude Desktop which authorization server handles sign-in for a managed MCP server. They accompany `oauth.clientId` in an MDM or bootstrap configuration, and the administrator picks one of three forms:

- `oauth.tenantId` together with `oauth.scope`, for Microsoft Entra ID
- one `oauth.authorizationServer` entry
- `oauth.authorizationUrl` together with `oauth.tokenUrl`

Listing several `oauth.authorizationServer` entries works differently: the server that Claude Desktop discovers then has to match one of the listed entries.